An IT architect at a retail chain runs Claude Code under `managed-mcp.json`, the file that takes exclusive control of MCP servers. He wants staff to have their claude.ai connectors back, all except one that the company has decided to drop. He also worries that opening this door would bring back every server bundled in plugins.

The managed setting `"allowAllClaudeAiMcps": true` fits. With it enabled, Claude Code loads the same claude.ai connectors that it would load if `managed-mcp.json` weren't deployed. Allowlists and denylists still apply to those connectors, so he blocks the unwanted one with an entry in `deniedMcpServers` and leaves the rest available.

His worry about plugins is unfounded. The setting affects only the claude.ai connectors that Claude Code fetches itself, and plugin-provided servers stay suppressed.